**Watching a branch for newer commits while devices stay pinned**

An administrator who pins a git plugin marketplace to one commit, by putting a full SHA in `ref`, may still want the in-app configuration window of Claude Desktop on 3P to search a particular branch or tag for something newer. The window does this in version 20.24353.0 or later, and devices keep getting the pinned version regardless. The branch or tag to search is given in the entry's `syncRef` field.